**Running one file, class or method of the Browser Use Demo tests**

When only part of the Browser Use Demo test suite in Anthropic's claude-quickstarts repository needs to run, the target can be a file, a class or a method. For a single file, the command is:

```bash
pytest tests/test_message_renderer.py -v
```

For the class `TestMessageRenderer`, or for the method `test_render_string_message` of the class `TestRenderMethod`, the names are joined to the path with pytest's `::` syntax:

```bash
pytest tests/test_message_renderer.py::TestMessageRenderer -v
pytest tests/test_message_renderer.py::TestRenderMethod::test_render_string_message -v
```